Priya leads a backend team and hears different requests for connecting Claude Code to the world outside the terminal. One engineer wants to hand off a chore, another wants CI results to reach Claude, and a third wants to nudge a session from the train.

Claude Code has five features for this, each suited to different work:

- **Cloud sessions** run self-contained tasks in a fresh sandbox cloned from GitHub.
- **Claude Tag** starts a cloud session from an `@Claude` mention in a channel or thread.
- **Standard MCP servers** give Claude on-demand access to read or query a system.
- **Remote Control** drives a local session from claude.ai or the Claude mobile app.
- **Channels** push messages from non-Claude sources into a running local session.

Channels are a research preview, unavailable on Amazon Bedrock, Google Cloud's Agent Platform, or Microsoft Foundry. Team and Enterprise organizations must enable them first.